**Decision guide: which connector answers the question when Zoho CRM is connected?**

The Small Business plugin from Anthropic treats one connected CRM as the business's CRM of record, meaning the only CRM its skills read for the lead pool and pipeline totals. The plugin's shared reference, `crm-of-record.md`, also sets the limits of Zoho CRM in that role. Zoho holds contacts, leads, deals and activity. It does not stand in for a mail connector, a calendar or a source of revenue figures.

*Who are the open leads?* Zoho answers this from its `Leads` module.

*What became of a lead that is no longer in the open pool?* If it was converted, Zoho turned it into three records: a Contact, an Account and a Deal. The original lead left the open pool at that point.

*What is in the pipeline?* Zoho's Deals carry `Deal_Name`, `Stage`, `Amount` and `Closing_Date`.

*What activity was logged?* Zoho keeps it as records in `Calls` or `Tasks`, or as a Note.

*What did the prospect say by email?* That context requires Gmail.

*When is the owner free to meet?* Open time slots require Calendar.

*How much revenue came in?* Zoho CRM is not the place to look, because the reference rules it out as a revenue source.

The Gmail and Calendar requirement is not peculiar to Zoho. HubSpot, Monday.com, Salesforce and Zoho CRM are peers in the plugin, and a skill that needs email context or free slots depends on Gmail and Calendar no matter which of them sits behind it.